Waiting for the stop reason before executing a tool is the usual rule in a Claude API agent loop. A tool that only reads data and depends on no other call can be launched sooner, once its input has been parsed and has passed validation against the tool's schema. If the final stop reason is not `tool_use`, the result gets thrown away. The exception is limited to read-only tools because it skips the stop-reason check. The streamed signal for this early launch is the call's own `content_block_stop` event.